**Q: I was reading the Zoom plugin's token code and saw a "- 10" in the caching line. That's so the cached copy disappears a little before Zoom's token expires, right?**

Correct. In the Zoom plugin's guide "Backend Automation with Server-to-Server OAuth" (anthropics/knowledge-work-plugins), the function `getZoomToken()` first looks in Redis for the key `zoom_s2s_token`:

```javascript
let token = await client.get('zoom_s2s_token');
```

When the key is missing, the function requests a new token from Zoom and stores it with `setex`:

```javascript
await client.setex('zoom_s2s_token', response.data.expires_in - 10, token);
```

The second argument is the TTL, or time to live, of the cache entry. Setting it to `expires_in - 10` leaves a 10-second buffer before the token actually expires. When the key is present, the function returns the cached token without making a new request.